How many output tokens did a streamed reply from Claude use? In PHP the number is available on the final message, so the stream from `$client->messages->createStream(...)` is first passed through the Anthropic PHP SDK's `MessageAccumulator`. The message that it produces includes usage, and the count is at `$message->usage->outputTokens`.

```php
use Anthropic\Lib\Streaming\MessageAccumulator;

$accumulator = MessageAccumulator::forMessages();
foreach ($stream as $event) {
    $accumulator->accumulate($event);
}
if (!$accumulator->isComplete()) {
    throw new RuntimeException('The stream ended early');
}

$message = $accumulator->message();
echo $message->usage->outputTokens, "\n";
```